`web_search_result` is the `type` of each item in the `content` array of a `web_search_tool_result` block, the block that delivers search results in a streamed Claude Messages API response. An item has four other fields: `title`, `url`, `encrypted_content` and `page_age`. The last of these can be `null`, as in this item from an example `claude-opus-5-6` stream, shown with the encrypted value shortened:

```json
{"type":"web_search_result","title":"Weather in New York City in May 2025 (New York) - detailed Weather Forecast for a month","url":"https://world-weather.info/forecast/usa/new_york/may-2025/","encrypted_content":"Ev0DCioIAxgCIiQ3NmU4ZmI4OC1k...","page_age":null}
```